# Troubleshooting: artifacts in the claude-api skill's eval report

The claude-api skill generates `report.html` for an eval of a Claude app with either the full viewer (`build-report.mjs`) or the lite builder (`build-report-lite.mjs`). Artifacts are files that cases consume or produce, declared as attachments with a `kind` and a `ref` path.

**No artifact appears anywhere in the report.**
Check which builder ran. Prebuilt rendering for input PDFs and images, computer-use screenshots, generated HTML, SVG and plots, and files the model wrote exists only in the full viewer. The full viewer is not extracted with the skill and is usually absent. The lite report draws none of these artifacts. It links each trace file, and you open the `ref` paths yourself.

**A docx or pptx shows only as a download chip.**
That is the expected display. The full viewer treats each kind as follows, and every kind has a Hide/Show toggle:

| Kind | Display |
|---|---|
| `image`, `svg` | inline |
| `html` | sandboxed, scrollable iframe |
| `pdf` | the browser's native viewer |
| `json`, `text` | a `<pre>` element |
| anything else (`file`: docx, pptx, ...) | download chip |

**One attachment is a link while similar ones display normally.**
Look at the file size. The full viewer inlines files under about 2 MB into `report.html`, and larger files remain download links.

**The runner's results are shaped differently from what the builder reads.**
Compare the fields with `shared/evals/report/SCHEMA.md` in the skill, which is the field reference for results. A custom adapter is a feature of the full viewer alone, so it is not available with the lite builder.